**Q: Do I have to install an SDK to try Agent Skills on the Claude API? I mostly live in the terminal.**

An SDK is optional. For tooling, you can use either a client SDK for your language or the pair `curl` and `jq`, so a terminal-only setup works. Two other things are expected. One is a Claude Console account, which you can create at platform.claude.com, or you can sign in if you already have one. The other is basic familiarity with making API requests. Once the account exists, you pick a way to authenticate, such as signing in with the `ant` CLI or using an API key, and then you can start calling Skills such as the PowerPoint one.